scVI and scANVI are the two models that the scvi-tools skill of Anthropic's Bio-Research plugin assigns to single-cell RNA sequencing (scRNA-seq) data in its model selection guide. According to that guide, scVI serves unsupervised integration, differential expression (DE) and imputation. The guide pairs scANVI with scRNA-seq data that comes with labels, and gives its primary uses as label transfer and semi-supervised integration.